**Normally when a tool call goes wrong I'd tell Claude with an `is_error` result. How do I do that when the streamed arguments are garbage JSON?**

In that case you can't. With the beta tool runner in the Claude TypeScript SDK and `stream: true`, tool-input JSON that cannot be parsed at all makes the `for await` loop over the runner reject. An `is_error` tool result has to answer a specific `tool_use_id`, and here the `tool_use` block never completed, so no such ID exists. Recover by re-issuing the turn. Catch the rejection, rethrow anything that is an `Anthropic.APIError`, and build a fresh runner, with a cap on consecutive failures:

```typescript
runner = client.beta.messages.toolRunner({ ...runner.params });
```

The failed turn was never appended to `runner.params`, so the conversation resumes from just before it.